Each time a new instrument arrives, an automation engineer at a research institute braces for a long stretch of work connecting it to the software that will control it. His manager asks whether anything could shorten the schedule if AI agents are to drive the equipment.

He points to the Model Hardware Standard (MHS), a shared specification for AI agents to safely operate lab and manufacturing devices. In its Aug 27, 2026 announcement of the research preview, Anthropic said that MHS "cuts integration work that usually takes weeks or months to hours or minutes."

When he writes this into his planning memo, he attributes the figure to Anthropic, because it is the company's own claim. He also records two conditions from the same announcement: access to the preview is by application, and Claude's spatial and physical reasoning has limits that still require expert oversight.